**Runbook: cancelling an active Claude Managed Agents session before your worker shuts down**

Use this procedure when a TypeScript service that drives a Managed Agents session has to stop the agent's current work and exit. It assumes that `stream` is the session's open event stream.

**Step 1. Send the interrupt.** It travels as an ordinary event:

```ts
await client.beta.sessions.events.send(session.id, {
  events: [{ type: 'user.interrupt' }],
})
```

**Step 2. Do not exit yet.** The session continues working until it reaches a safe boundary, and only then goes idle. A completed `send()` call does not show that the agent has stopped.

**Step 3. Drain the stream.**

```ts
for await (const event of stream) {
  if (event.type === 'session.status_terminated') break
  if (event.type === 'session.status_idle' && event.stop_reason.type !== 'requires_action') break
}
```

Two conditions end this loop: the session terminated, or it went idle for a reason other than `requires_action`. An idle event with `requires_action` means the agent is waiting on a client-side event such as a tool confirmation, and the loop must continue past it.

**Step 4. Verify.** Check the outcome with `sessions.retrieve()`.

**Exception.** A `user.interrupt` sent while the session is paused at its budget is accepted and ignored, and it never appears on the stream.

**Reference code.** The example `interrupt.ts` runs this sequence: it interrupts the moment `span.model_request_start` shows up, drains until idle, and verifies through `sessions.retrieve()`. If the session was waiting for a tool approval, the companion example `tool-permissions.ts` shows the `user.tool_confirmation` round-trip.